**Q: We're about to tighten the server-wide domain allowlist on self-hosted Claude Managed Agents. I figure agents created earlier are grandfathered in and can keep their old domains, right?**

Don't count on that. An existing agent that conflicts with the server's web tool limits has to be updated before you start sessions with it. Suppose an older agent lists a domain that your new `web_tools.allowed_domains` value leaves out: edit the agent so it fits the limits, then start its sessions. The server also checks at save time. It refuses to save an agent that conflicts with the limits, such as one naming a domain you don't allow. Review your agents against the new list as part of the rollout.